# Verification Formulas in the Pitch Agent's Pitch-Deck Skill

Anthropic's GitHub repository anthropics/financial-services contains a Pitch Agent plugin whose pitch-deck skill ships a reference file, calculation-standards.md, titled "Calculation Verification Reference". The file starts from the premise that source data already holds calculated figures. Its formulas exist to confirm that those figures are accurate before they populate a template.

**Projecting a market.** CAGR, the compound annual growth rate, carries a base-year market size (the Present Value) forward:

```
Future Value = Present Value × (1 + CAGR)^n
```

The rate is entered as a decimal, so 16.4% becomes 0.164. The exponent n counts the years from base to target: 2024→2030 is 6 and 2025→2030 is 5. A claim that $22.1bn in 2024 reaches $55.0bn in 2030 at 16.4% holds, because 22.1 × 2.488 = 55.0.

**Measuring growth.** One formula covers year-over-year (YoY) change and another recovers a CAGR from two endpoints:

```
YoY Growth = (Current Year - Prior Year) ÷ Prior Year × 100
CAGR = (End Value ÷ Start Value)^(1/n) - 1
```

**Valuing a deal.** A multiple divides Enterprise Value (EV) by a metric, either revenue or EBITDA (earnings before interest, taxes, depreciation and amortization), and never the reverse. Multiplying the metric by the multiple yields the implied EV.

```
EV/Revenue Multiple = Enterprise Value ÷ Revenue
EV/EBITDA Multiple = Enterprise Value ÷ EBITDA
```

For a $436m deal on $45m of revenue, 436 ÷ 45 = 9.69, which supports a stated 9.7x.

**Sizing a segment.** Market share expresses a segment as a percentage of the whole:

```
Market Share = (Segment Size ÷ Total Market Size) × 100
```

An $18bn online segment in a $65bn market works out to 27.7%, or about 28%.